**Q: We don't ask for JSON outputs at all, only strict tool use. My understanding is that Structured Outputs v2 on Claude Opus 5.6 affects us anyway. Correct?**

Correct. On Claude Opus 5.6 and Claude Sonnet 5.6, Structured Outputs v2 removes the API's guarantee that a response matches the developer's schema, and Anthropic's Dec 21, 2026 changelog entry says of this change: "This applies to JSON outputs and strict tool use." An app that relies only on strict tool use loses the schema-match guarantee just as an app that relies on JSON outputs does. Anthropic calls this a breaking change and advises updating the app before switching to either model.